Aquarium hobbyists ask a shop's assistant for exact filter maintenance steps, and they want to see the manufacturer's wording. The assistant has only search, so it works from a couple of lines of each result while the procedure sits deep in a long online manual.

The web fetch tool on Claude Platform retrieves a page's complete content, which lets Claude cite specific passages. Declare it beside the web search tool:

```json
{
  "tools": [
    { "type": "web_search_20260209", "name": "web_search" },
    { "type": "web_fetch_20260209", "name": "web_fetch" }
  ]
}
```

Search surfaces the manual's URL, and fetch pulls in the full page. The pairing is useful whenever an answer lives in long-form content that a search snippet can't fully capture, with documentation pages, articles and specifications as typical cases.